**Making the approval redirect conditional in a Linked billing integration**

Code that always redirects the browser when a customer starts linking has a missing branch. Linking is how a customer approves your app so that you can bill Claude API requests to their Claude organization through Linked billing, which is in beta on Claude Platform. Sending them to the approval page is correct only after one earlier call has worked, and if that call returns a failure, the browser should not be redirected. The call in question is the pushed authorization request.